`extractTrackingNumber(body)` is a TypeScript helper in the Package Tracking Watcher, a listener script in the Claude Agent SDK email agent demo. It tries three regular expressions in order on the email body and returns the first match, or `null`. The example handler computes the number but leaves it out of the notification.

```typescript
function extractTrackingNumber(body: string): string | null {
  const patterns = [
    /\b[0-9]{10,}\b/,           // Generic long number
    /\b1Z[A-Z0-9]{16}\b/,       // UPS
    /\b[0-9]{12,22}\b/          // FedEx
  ];

  for (const pattern of patterns) {
    const match = body.match(pattern);
    if (match) return match[0];
  }

  return null;
}
```